Three attempts, three 400 errors. Wei, a data analyst at a sports league, is trying to change the model of her statistics agent. She first sent `claude-sonnet-5-5`, then `anthropic.claude-sonnet-5-5`, and finally an inference profile ARN from her notes.

The beta Update Agent endpoint of Claude Managed Agents on Amazon Bedrock (`POST /anthropic/v1/agents/{agent_id}`) refuses exactly these three kinds of `model` value with a 400 error:

- a Claude model name, such as `claude-sonnet-5-5`
- an ID that has no geography prefix, such as `anthropic.claude-sonnet-5-5`
- an inference profile ARN

Amazon Bedrock accepts the inference profile ID, whose prefix (such as `us.`, `eu.` or `global.`) decides where the model runs. Wei's request needs this body:

```json
{"model": "us.anthropic.claude-sonnet-5-5"}
```

The same ID may instead be placed in an object as `id`.